PowerShell commands start sooner on Windows since version 2.1.346 of Claude Code, Anthropic's agentic coding tool. The changelog gives the conditions for the faster start: sessions on Bedrock, Vertex and Foundry, and sessions with telemetry off. Anyone who doesn't want this behavior can turn it off by setting `CLAUDE_CODE_DISABLE_SHELL_HEAD_START=1`.